**Checking in the proxy log that the token exchange goes through the tunnel**

During a sign-in, the proxy's log should show a token request coming in and an answer from the authorization server. Seeing both confirms that the OAuth token exchange for a Claude Enterprise MCP tunnel connector now passes through the tunnel. Two earlier steps make this possible: the authorization server gets a tunnel route, and, working with an Owner or Primary Owner, you enter that route's tunnel hostname in the Tunnel OAuth configuration under **Token endpoint** and any **Registration endpoint**. Members reconnect after these changes.